Valid values for `ExpiresInSeconds`, the Claude API Go SDK field that makes a Files API upload expire, are whole numbers from 3,600 to 7,776,000. The lower bound is 1 hour and the upper bound is 90 days. Seconds are counted from the upload, so `anthropic.Int(3600)` means the file expires one hour after it is uploaded.

```go
ExpiresInSeconds: anthropic.Int(3600),    // minimum: 1 hour
```

The field belongs to `anthropic.FileUploadParams`, which is passed to `client.Files.Upload` in SDK 1.65.0 or later with no beta header. The expiry can't be changed later and doesn't guarantee deletion.